The bookkeeper at a wedding-planning startup asks where the company's Claude subscription is managed, and the developer has been searching among the native AWS services without finding it. The startup's seating-chart helper recently moved from Amazon Bedrock to Claude Platform on AWS, the Anthropic-operated way to use the Claude API through an AWS account.

AWS Marketplace is the place to go. Both the subscription and the billing for Claude Platform on AWS are managed there, at aws.amazon.com/marketplace. AWS is still the invoicing party, as it was on Bedrock, but the billing channel has changed from a native AWS service to AWS Marketplace. AWS commitment retirement stays the same.

One thing doesn't carry over automatically: negotiated discounts and AWS Marketplace private offers. If the startup had either on Bedrock, it should work with its Anthropic account representative to set up commercial terms for Claude Platform on AWS.